A developer advocate, Marcus, publishes an extension for Claude Code whose repository pulls in a second repository. Some users reported a failed install, and others saw a warning where they expected a success message.

Two changes in Claude Code 2.1.323 match those reports. First, marketplace and plugin installs fail when a git submodule, a repository nested inside another, isn't on the commit its repository records. Marcus checks whether his submodule lines up with the recorded commit.

Second, both `claude plugin install` and `/plugin` show a warning instead of success when a plugin's install command writes to stderr, the error output stream. If Marcus's install command prints anything to stderr, his users get the warning, so he reviews what that command outputs.